**Questions and answers: switching Claude models in the middle of a conversation with thinking blocks**

*Does it matter whether I move to a newer model or an older one?*
It matters for the reasoning and not for the outcome of the call. Direction determines whether earlier `thinking` blocks are used. Claude Fable 5.1 reads blocks from Claude Opus 5 and Claude Fable 5, while those two models cannot read blocks from Claude Fable 5.1. As of 2026-09-03, the request succeeds either way.

*How does the Claude API decide whether a block is readable?*
It applies the model check, using the producing model recorded in the block's `signature`. The reader must be that same model or a member of a fixed set of other models allowed to read its blocks. The full list is on the Preserved thinking page, under "Which model switches keep the reasoning on the Claude API".

*What happens to a block that fails?*
The API drops it from that call. Rejection is not an option, since the model check has no setting that turns a failure into an error.

*Will the switch look like I tampered with the history?*
No. The prefix check, which confirms that the conversation before a block is unchanged, works from the signature's conversation record. The `model` request field is excluded from that record, so a switch alone always leaves this check intact.

*Do Amazon Bedrock and Microsoft Foundry follow different rules?*
They do not. Model switches behave identically across platforms, and a pairing that works on one works on every platform offering both models, subject to the account rules for preserved thinking.